**Three skills for scientists working with AI**

How can a researcher get analysis help on sensitive data while keeping that data unshared? What should a request look like so that the answer exposes its code, assumptions and sources for checking? Once an entire workflow is handed over, how does one test whether the output deserves trust? These three questions match the skills taught in "AI Fluency for Scientists (beta)", a course on Claude Academy.